Priya runs infrastructure for a small tutoring company and keeps its Anthropic organization in Terraform. Browsing the provider's reference pages, she finds two entries that both describe workspaces and wonders whether the second one is a separate kind of object that she would have to create.

It is not. The Anthropic Terraform provider, installed from `anthropics/anthropic` and currently in public beta, includes a data source named `anthropic_beta_workspace`. It represents a workspace together with the arguments that are still in beta, and the workspace it describes is the same one that `anthropic_workspace` manages. Priya can read her existing workspace through it by passing the Workspace's ID:

```hcl
data "anthropic_beta_workspace" "tutoring" {
  workspace_id = var.workspace_id
}
```

Because the provider is pre-release software, Anthropic warns that breaking changes may require updates to her configuration.